**We need our own bookkeeping for Managed Agents previews. Are we locked into the SDK's accumulator?**

No. Each SDK that supports event deltas, the beta live-preview feature of Claude Managed Agents, includes an accumulator helper that tracks the content block `index` (spelled `Index` in C# and Go) for you, but using it is optional.

For custom bookkeeping, a manual pattern works in any language, applied to the SDK's generated event types. Keep preview text in a temporary map whose key is `(event_id, index)`: the event being previewed and the content block being extended. Treat the buffered event, the `agent.message` emitted once the model request completes, as the record. Then reconcile the preview with that record for each model request.